**`event_deltas[]` query parameter**

`event_deltas[]` is an optional query parameter of Stream Session Thread Events (`GET /v1/sessions/{session_id}/threads/{thread_id}/stream`), a beta Managed Agents endpoint in the Claude API. Its type is an array of `BetaManagedAgentsDeltaType`. Setting it makes the connection receive streaming deltas, named `event_start` and `event_delta`, in addition to the thread's regular events. Deltas are previews sent while an event is being produced, ahead of the event itself. They are best-effort, and the final event holds the complete content.